# Questions and answers: trusting an MCP Inspector load-test summary

These questions concern the summary that the MCP Inspector reports at the end of a load test, a run of repeated, concurrent calls to an MCP server.

**Why is `elapsedMs` larger than my `--load-duration`?**
The duration ends the starting of new calls, and calls already in flight run to completion. The overshoot is at most one call, and each call is limited by the server's request timeout, set as `requestTimeout` in the catalog or config file.

**Over what period is a slow-paced run measured?**
A run that reaches its `--load-duration` is measured over that whole window at least. Five seconds at `--load-rate 1` is reported as 1 call per second.

**How do I know whether the run finished as configured?**
Look for `stoppedEarly`. It appears when the run ended before its bounds and gives a `reason` and a `detail`.

**Why does my summary lack `stages` or `intervals`?**
Such blocks are written only when the mode that fills them is on. A scenario adds `steps`, a stepped run adds `stages`, and `intervals`, `warmup`, `openLoop`, `connections`, `churn`, `fanout` and `workers` each depend on their own mode. A default run includes none of them.

**Are the percentiles exact?**
For a short run they are. The Inspector computes `p50`, `p90`, `p95`, `p99` and `p999` by nearest rank and holds the first 10,000 latencies of each kind exactly. Beyond that, values go into a histogram that keeps memory bounded and yields percentiles within 1% of the exact value. `p999` is the 99.9th percentile.

**Do `min`, `max` and `mean` become approximate too?**
No. Those three stay exact for a run of any length.